**Q: The workflow result is `{"type": "completed"}`, but the output covers fewer documents than I gave it. Where do I look for what went missing?**

**A:** Look at the events of each of the run's threads. In Claude Managed Agents (beta), `completed` states that the workflow finished running and nothing about whether the work passed. A workflow run can reach `completed` even when work on its threads failed or a thread couldn't be created. The run's threads are those whose `session.thread_created` event had its `workflow_run_id`. Since the workflow program can handle a failed agent and continue, it also helps to tell the session's agent to report what failed.